**Claude Opus 5 "system card": that's the list of specs and rate cards, right?**

*I assumed a system card was a spec sheet with token limits and prices, so I skipped it. A teammate says I have it wrong.*

Your teammate is correct. The Claude Opus 5 system card is the document in which Anthropic records the model's safety evaluations and its deployment decisions. You can read it on Anthropic's main site:

https://www.anthropic.com/claude-opus-5-system-card

Open it when your question is how Claude Opus 5 was evaluated for safety or what was decided about deploying it. Specs such as the 1M-token context window and the $5 input and $25 output price per million tokens are on the Claude Opus 5 model overview at https://platform.claude.com/docs/en/models/opus-5/overview.